**Expected audience**, shown on an app's **Client authentication** tab, is the value that a client assertion's `aud` claim has to equal in Sign in with Claude (Claude Platform, beta). The client assertion is one way for the app to authenticate to `auth.claude.com`: a JSON Web Token (JWT) with a short lifetime, issued by the developer's identity provider. When configuring that provider to mint the token, set `aud` to exactly what the tab displays.